**I don't write code. Is Claude Cowork only for developers?**

No. Anthropic describes Claude Cowork as providing "agentic capabilities for non-technical knowledge work." The product gives Claude access to a user's local files and lets it complete tasks autonomously. The three Miro employees featured in Anthropic's customer Q&A "How Miro's champions run their week with Claude Cowork" show the kind of work involved: a Senior Product Marketing Manager, an Influencer Marketing Manager and a Scaled Success Lead for Global Programs. Their uses included reviewing influencer scripts against an event brief, keeping a project-tracking table up to date and talking through half-formed problems.